**How can I tell whether an unmatched pre-warm did anything for my extended-thinking calls?**

*Experienced with caching, stuck on this one. Claude 4.6 model, `thinking.type: "enabled"` in production, and the `max_tokens: 0` pre-warm has to omit it.*

Measure it. Send the pre-warm, then send the first real request and read `cache_read_input_tokens` on that response. Tokens counted there show that the request read from the prompt cache, and none means the pre-warmed entry was missed.

There's no general answer to look up. Thinking settings are rendered into the prompt, caching is a prefix match, and the result depends on where the model places the thinking configuration. Anthropic's docs don't state that position per model. Test each model you use among those accepting extended thinking on the Claude API: Claude 4.6 and earlier, plus Claude Mythos Preview.